# Worked example: four answers from one Claude turn

A user asks, "What's the weather in SF and NYC, and what time is it there?" The question covers two cities and two kinds of lookup. This example follows it through the Claude API with the Python SDK and `claude-opus-5-6`, where `client` is an `Anthropic()` instance and `tools` defines `get_weather` (input `location`) and `get_time` (input `timezone`).

**Step 1: send the question.** No setting has to be switched on, because parallel tool use, meaning several tool calls inside one response, is the default.

```python
messages = [{"role": "user",
             "content": "What's the weather in SF and NYC, and what time is it there?"}]
response = client.messages.create(
    model="claude-opus-5-6", max_tokens=1024, messages=messages, tools=tools
)
tool_uses = [block for block in response.content if block.type == "tool_use"]
print(len(tool_uses) > 1)
```

A response that calls tools carries the `stop_reason` value `tool_use`, and its single assistant turn can hold several `tool_use` blocks. `True` means the calls came in parallel.

**Step 2: answer every call.** Each `tool_use` block gets exactly one `tool_result`, linked through `tool_use_id`. Fixed values stand in for real lookups here.

```python
tool_results = []
for tool_use in tool_uses:
    if tool_use.name == "get_weather":
        sf = "San Francisco" in str(tool_use.input)
        result = "San Francisco: 68°F, partly cloudy" if sf else "New York: 45°F, clear skies"
    else:
        result = "2:30 PM PST" if "Los_Angeles" in str(tool_use.input) else "5:30 PM EST"
    tool_results.append(
        {"type": "tool_result", "tool_use_id": tool_use.id, "content": result}
    )
```

**Step 3: continue the conversation.** Claude's turn goes into the history unchanged, followed by one user message holding all the results. The second request passes the same `tools`.

```python
messages.extend([
    {"role": "assistant", "content": response.content},
    {"role": "user", "content": tool_results},
])
final_response = client.messages.create(
    model="claude-opus-5-6", max_tokens=1024, messages=messages, tools=tools
)
```

The text block in `final_response.content` is the answer for the user.